A strategy director at a mid-sized medical device company is preparing a board presentation. She wants a figure showing whether her peers have actually put AI into everyday use or are mostly still talking about it.

The foreword of Anthropic's Claude Science product guide cites numbers she can use, attributed to Deloitte's 2026 Life Sciences Outlook. That survey covered 280 biopharma and medtech leaders. Of them, 78% expected AI to play a central role in driving major change that year. Only 14% reported full implementation of AI tools into daily workflows, and another 40% were still working toward it.

On her slide she should credit the figures to Deloitte, give the sample of 280 leaders, and keep the three numbers distinct: 78% measures expectation, 14% measures full implementation, and 40% measures work still in progress. The contrast between 78% and 14% answers her question.